**Pairing session notes: a release-notes tool on the Anthropic C# SDK**

Priya and Tom spent an afternoon on a small .NET tool that asks Claude to draft release notes.

Tom confirmed that the project met the SDK's requirement, .NET Standard 2.0 or later, and ran `dotnet add package Anthropic` to pull the package from NuGet. Priya noted that the SDK also offers `IChatClient` integration, which they did not need yet.

Tom asked which property takes the credential. Priya said it depends on what he holds: a Developer API key goes in `ApiKey`, while an access token, such as one that Workload Identity Federation issues, goes in `AuthToken`. He had a key.

```csharp
using System;
using Anthropic;
using Anthropic.Models.Messages;

AnthropicClient client = new() { ApiKey = "my-anthropic-api-key" };

MessageCreateParams parameters = new()
{
    MaxTokens = 1024,
    Messages = [new UserMessageParam { Content = "Draft a release note for a faster search page." }],
    Model = Model.ClaudeOpus5_6,
};

var message = await client
    .WithOptions(options => options with { Timeout = TimeSpan.FromSeconds(42) })
    .Messages.Create(parameters);

foreach (var block in message.Content)
{
    if (block.TryPickText(out var textBlock))
    {
        Console.WriteLine(textBlock.Text);
    }
}
```

The lambda handed to `WithOptions` uses a `with` expression to produce options with a 42-second timeout for that call. To print only the words of the reply, they walked `message.Content` and let `TryPickText` select the text blocks.

Last, Tom wanted output while the reply was still arriving. The streaming method returns `IAsyncEnumerable`, so he consumed it with `await foreach`, passing the `parameters` object they already had:

```csharp
await foreach (var chunk in client.Messages.CreateStreaming(parameters))
{
    Console.WriteLine(chunk);
}
```